A freelance web developer keeps a client's storefront code in a Claude project, added from GitHub two weeks ago. A teammate has since pushed a rewritten checkout page, and Claude's answers still describe the old one. His plan is to remove the repository from the project and pick all the files again.

There is a shorter way. In a Claude project that uses the GitHub integration, clicking "Sync now" fetches the latest changes from the repository and updates every file and folder that was previously selected, so he doesn't have to rebuild his selection. It is worth refreshing periodically, and especially before starting a new analysis or after significant changes to the repository. If he also wants Claude to look at different files or folders, the "Configure files" icon is where he modifies the selection.